**My Claude Code error ends with `Update or unset the environment variable`, while my colleague's mentioned using a subscription instead. Why is mine different, and is unsetting enough?**

The full message, `Your ANTHROPIC_API_KEY belongs to a disabled organization · Update or unset the environment variable`, appears when Claude Code finds no claude.ai login to fall back to. Unsetting alone therefore isn't the whole fix. You have two routes. One is to unset `ANTHROPIC_API_KEY` in your shell and then run `/login` in a Claude Code session. The other is to replace the key with one from an active Console organization. If you run Claude Code in bare mode, take the second route and replace the key.